**`store.readiness_grace_seconds` in Claude apps gateway**

`store.readiness_grace_seconds` is a `gateway.yaml` setting for Claude apps gateway, the private endpoint for Claude Code sessions. It keeps gateway tasks passing the `GET /readyz` health check through a short database outage, such as an Amazon RDS failover. In the worked AWS example on ECS Fargate, the store is Amazon RDS for PostgreSQL and the load balancer's target group probes `/readyz`. The example config shows the key commented out with a value of 300. Uncommented, it reads:

```yaml
store:
  postgres_url: ${GATEWAY_POSTGRES_URL}
  readiness_grace_seconds: 300
```